"Always address customers by their first name" and "Use empathetic language" are two rules kept in `customer_service_guidelines.xml`. Claude reaches them in stages after a user requests help with a support ticket: a listing of `/memories` turns up that file alongside `refund_policies.xml`, and a second request opens the guidelines. The saved rules then inform the help Claude gives with the response. This sequence illustrates how a Claude 4 or later model uses the memory tool on the Claude API.